# Calling Claude with the OpenAI Python SDK: first request

Anthropic's OpenAI SDK compatibility layer lets code written for an official OpenAI SDK send requests to the Claude API. It exists mainly so that you can test and compare model capabilities, and it is not considered a long-term or production-ready solution for most use cases.

Three settings change in every project:

1. **Base URL.** Set it to `https://api.anthropic.com/v1/`.
2. **Key.** Use a Developer API key from the Claude Console where the OpenAI key was.
3. **Model.** Name a Claude model, such as `claude-opus-5-6`.

A fourth change depends on the key. If it is a personal or service account key scoped to the organization, every request must also carry the `anthropic-workspace-id` header. Setting that header as a default on the client covers all calls.

This Python program makes a complete request to Claude Opus 5.6:

```python
import os

from openai import OpenAI

client = OpenAI(
    api_key=os.environ.get("ANTHROPIC_API_KEY"),
    base_url="https://api.anthropic.com/v1/",
)

response = client.chat.completions.create(
    model="claude-opus-5-6",
    messages=[
        {"role": "system", "content": "You are a helpful assistant."},
        {"role": "user", "content": "Who are you?"},
    ],
)

print(response.choices[0].message.content)
```

The reply text is in `response.choices[0].message.content`. The call goes through Chat Completions (`POST /v1/chat/completions`), which is the endpoint to use with this layer. OpenAI's Responses API (`POST /v1/responses`) is not supported, so an application built on it has to switch to Chat Completions before it can reach Claude this way.